**Q: I heard that when skill-creator compares two versions of a skill, the judge can't tell which output came from which version. True?**

That's true. Anthropic added comparator agents to skill-creator in the update it announced on March 3, 2026. A comparator agent handles A/B comparisons, and it supports two setups: one version of an Agent Skill against another version, or a skill against no skill at all. In both setups, the comparator judges the outputs without knowing which is which. The purpose is to let a skill author tell whether a change actually helped.